The head of operations at a publishing house has two questions for the leadership meeting. Is staff doing anything with Claude that the company wasn't doing before? And has anyone handed off their own repetitive chores? So far her evidence is hallway anecdotes.

Two sections of a smart report match these questions. Smart reports are a Claude Enterprise feature in which Claude reads a sample of transcripts for a chosen team, time range and set of products, then writes up what it found. "New to the organization" shows work that was new to the organization. "Automating their own work" shows work that people have automated for themselves.

The feature is off by default. A Primary Owner or Owner enables it, after which a Primary Owner, Owner, Admin, or custom role with Analytics view access can create and view reports.